Enterprise-managed authorization is the Claude feature through which admins provision Model Context Protocol (MCP) connectors using the organization's identity provider. The connector access that it grants is not tied to a single Claude product. Anthropic states that access stays consistent across three of them: Claude chat, Claude Code, and Cowork.